A database operations tool asks Claude for migration plans. The engineers who review those plans want a short account of how Claude reasoned, streamed along with the plan.

Adaptive thinking in the Claude Messages API covers this need. With it, Claude determines whether to think before answering, and the `display` setting controls what text the thinking carries. The value `"summarized"` returns a summary of the reasoning. Both go in one parameter, `thinking={"type": "adaptive", "display": "summarized"}`.

This Anthropic Python SDK request uses `claude-opus-5-6` with `max_tokens=20000` and prints the summary from `thinking_delta` events. The plan itself arrives in `text_delta` events.

```python
client = anthropic.Anthropic()

with client.messages.stream(
    model="claude-opus-5-6",
    max_tokens=20000,
    thinking={"type": "adaptive", "display": "summarized"},
    messages=[
        {"role": "user", "content": "Plan a no-downtime move of a 2 TB orders table."}
    ],
) as stream:
    for event in stream:
        if event.type == "content_block_delta":
            if event.delta.type == "thinking_delta":
                print(event.delta.thinking, end="", flush=True)
```